**Choosing a model for a cached, multi-turn thinking chat: which ones strip?**

Cache hits across a long conversation depend partly on whether the model keeps its earlier thinking blocks. Some Claude models drop them when a user message other than a tool result is sent, so the prompt cache misses starting at the earliest dropped block. By default that group consists of Claude Haiku 4.5 plus four models available only where a platform still serves them: Claude Opus 4, Claude Opus 4.1, Claude Sonnet 4 and Claude Sonnet 4.5. Claude Haiku 5.5, by contrast, keeps thinking from all earlier turns.